A 401 error on a Claude API request sent from a browser can come from an organization or workspace setting such as zero data retention (ZDR). Such settings block browser requests even after browser support has been turned on in the Anthropic TypeScript SDK. That support starts out disabled, which protects API credentials from exposure in webpage code, so a developer has to opt in when constructing the client. The opt-in is the client option `dangerouslyAllowBrowser` with the value `true`:

```typescript
const client = new Anthropic({ dangerouslyAllowBrowser: true });
```